**Q: A `~/.claude/remote/` folder showed up in my home directory on our server after I used a Claude Desktop SSH remote session. What's in there?**

That folder holds what the session needs on the host. It has five subfolders:

* `~/.claude/remote/srv/<version>/`: the remote server that Claude Desktop runs on the host
* `~/.claude/remote/ccd-cli/`: the Claude Code engine
* `~/.claude/remote/run/<id>/`: the server's socket, token, and log
* `~/.claude/remote/plugins/<id>/`: plugins synced from your device
* `~/.claude/remote/session-folders/`: the remote server's record of the folders that sessions have worked in

All of them sit in the home directory of the SSH user. If you're looking for the remote server's log, open `run/<id>/`.